Private DNS on an AWS PrivateLink interface endpoint makes the Claude Platform on AWS hostname, `aws-external-anthropic.{region}.api.aws`, resolve to that endpoint from inside your VPC. The hostname is the one in the base URL and serves as the service's private DNS name, so SDK and cURL requests keep their base URL. Don't confuse it with the endpoint service name, `com.amazonaws.{region}.aws-external-anthropic`, which is a different string.